`fileSource(...)` on `DocumentBlockParam.builder()` points a document block at a file already uploaded to the Claude Files API. In the Anthropic Java SDK its argument is the file's ID. Below, `meta` is the `FileMetadata` object returned by `client.files().upload(...)` (SDK 2.56.0 or later, no beta header), and the resulting block is how a message refers to that file.

```java
DocumentBlockParam doc = DocumentBlockParam.builder()
    .fileSource(meta.id())
    .build();
```